**Does tagging an existing Azure key finish the Azure side of Claude CMEK?**

No. Putting `anthropic-org-<ORGANIZATION_UUID>=true` on a key you already hold saves you from running `az keyvault key create`, and nothing more. Anthropic's application still has to exist in your tenant and still has to be given access to that key before Claude Platform or Claude Enterprise can use it as a customer-managed encryption key (CMEK). Those remaining tasks are creating Anthropic's service principal, `anthropic-cmek-client-us`, and assigning it the Key Vault Crypto Service Encryption User role.